Omnisend MCP, listed in the Claude marketplace, lets users work with Omnisend directly from Claude. Three activities open its description: creating campaigns and automations, building segments, and exploring the user's own Omnisend data. The first two produce something new in Omnisend, while the third looks at data that is already there.